The reach of a `system.message` event in Claude Managed Agents extends past a single exchange: its content governs the turn it accompanies and every turn that follows. That persistence makes it a fit for a different persona, revised constraints, or context fetched at runtime, such as the user's timezone. The event appends to the session's system context without replacing the agent's `system` prompt, and it requires a primary model that supports it.